**Finding and referencing a plugin's MCP server**

After loading a Claude Code plugin, you can run `/mcp` to confirm that its MCP server appears. The entry carries more than the short name from the configuration: Claude Code puts the word `plugin` and the plugin's name in front, separated by colons. A `db` server shipped by `my-plugin` is therefore listed as `plugin:my-plugin:db`. Write that full string whenever an `mcp_tool` hook has to identify the server. The general form is `plugin:<plugin>:<server>`.